**I've administered Tableau for years, and I assumed the Tableau plugin for Claude could only list extract refresh tasks, with nothing for changing them. Is that so?**

No, the plugin goes further than listing. Tableau's plugin in the Claude marketplace includes three tools for extract refresh tasks, and two of them are named for making changes:

- list-extract-refresh-tasks
- delete-extract-refresh-task
- update-cloud-extract-refresh-task

The first is the listing tool you expected. The second is a delete tool and the third is an update tool. Note that the update tool has "cloud" in its name, update-cloud-extract-refresh-task, while the list and delete tools do not include that word.